Finding the right information in a dense data set is one quality, and synthesizing that information correctly is the other. Together they account for Claude Fable 5's gains in testing at the finance AI company Hebbia, according to an explanation published in July 2026. "These seem like fundamental model capabilities, but they have massive impact when we think about finance and research workflows," said the person who gave that explanation, Hebbia's founding product manager, Divya Mehta.